Routing an incoming user profile event to the right code requires reading the nested object, because the outer `type` says only `event`. This sample comes from organization webhooks, a Claude API beta in which Anthropic doesn't send user profile events (their delivery isn't live):

```json
{"type": "event", "id": "whe_4f2a9c1e7b3d5a8f0e6c2b9d1a7f3e5c", "created_at": "2026-10-15T17:02:41Z", "data": {"type": "user_profile.enforcement_action_opened", "id": "uprof_011CZkZCu8hGbp5mYRQgUmz9", "enforcement_action_id": "enac_011CZkZEq4TnWb7xLfRgPm2v", "organization_id": "org_011CZkZBj9RsYd3wNcHvKq6t"}}
```

The name to dispatch on, `user_profile.enforcement_action_opened` in this case, is found in `data.type`.